**Claude Sonnet 5.5: accepted computer use tools**

On the Claude API and on Google Cloud, Claude Sonnet 5.5 takes only the computer toolset for computer use (desktop control), and a request with the earlier `computer_20251124` tool returns a 400. Amazon Bedrock still accepts `computer_20251124` for Sonnet 5.5. The `computer_20250124` tool is accepted for this model on no platform at all. Declare the toolset as:

```json
{"type": "computer_toolset_20260801"}
```